A 2.8% improvement over the best single-agent runs is what Anthropic reported for Opus 4.6 on BrowseComp, a benchmark that tests how well agents browse the web. The gain, described in Anthropic's April 2026 article on agent harness design, came from letting the model isolate work on a specific task by forking into a fresh context window. That capability is the ability to spawn subagents.